`sendShareFrame` delivers one frame of a virtual screen share in the Zoom plugin's example for the Windows Meeting SDK. It is called on `share_sender_`, the stored `IZoomSDKShareSender*`, with a buffer, width, height and frame length. The example first converts the frame from BGR to YUV420 with OpenCV, computes `frameLen` as `yuv.total() * yuv.elemSize()`, and pauses 33 milliseconds after each send.

```cpp
cv::Mat yuv;
cv::cvtColor(frame, yuv, cv::COLOR_BGR2YUV_I420);
char* buffer = (char*)yuv.data;
int width = frame.cols;
int height = frame.rows;
int frameLen = yuv.total() * yuv.elemSize();
share_sender_->sendShareFrame(buffer, width, height, frameLen);
std::this_thread::sleep_for(std::chrono::milliseconds(33));
```